**Include, replace or omit: conditional content in the pre-meeting template**

The template behind the `/pre-meeting` skill in Anthropic's Claude for Financial Advisors plugin treats missing or inapplicable content differently from case to case. Four questions decide what appears in the later parts of the client review prep document.

**Does the household have a plan on file with the planning platform?** If it does not, the plan snapshot shows net worth only, and placeholder text fills the rest. Probability of success and goals read "not applicable — no plan on file". They are never shown as 0% and never dropped.

**Did the portfolio trail its benchmark?** If it did, Talking Points & Anticipated Questions begins with an Underperformance point that gives an honest explanation. If it did not, the point is omitted.

**Was the research platform read?** The template calls this system source 9. When it was not read, the research block disappears and the document says nothing about research anywhere. No line reports that research is missing, and no action item asks anyone to find, source or add it. A topic that the advisor named still appears, as a talking point built from the household's own sources.

**Is any line in the talking points part marked †?** Only then does that part carry the footnote "† flagged by [platform] for discussion; not a recommendation".

A missing plan is the one case of the four that the document states openly. In the other three, the conditional text is removed when its condition is not met.